An architecture practice is about to roll out its drawing-checklist instructions in two places: a client portal built on the Claude API, and claude.ai, where the architects work. The developer is looking for a switch that keeps the two copies identical.

No such sync exists for custom Agent Skills, the directories of `SKILL.md` plus bundled files that carry these instructions. The API, claude.ai and Claude Code each need separate uploads and management, so an organization that deploys on several surfaces implements its own synchronization process.

That process starts from Git, where the Skill source files live as the single source of truth. The practice might, for example, accept edits only through pull requests and add a release step that delivers the merged directory to both places: an upload through the Skills API for the portal and a separate upload on claude.ai.